Two colleagues disagree about an overnight remote session. Grace says she was asleep when a tool call was approved, while Daniel's spreadsheet marks it "approved by a human at the keyboard".

Daniel built that label from `decided_by`, a field in the Compliance API's "Retrieve remote session messages" endpoint (`GET /v1/compliance/apps/sessions/remote/{claude_remote_session_id}/messages`). It appears on Control blocks (`type: "control"`) with `subtype` `permission_response`, the answer to a request for permission to call a tool, and says who answered:

- `user`: the answer was sent from the session owner's signed-in Claude app. This does not show that a person was present.
- `service`: Anthropic decided.
- `none`: nobody answered.

The value is null when the answerer is not known, and more values may be added. Daniel's label claims too much; "sent from the owner's signed-in app" matches what `user` records.